A page of effective spend limits can hold more rows than the page size that was requested. The reason is that `GET /v1/organizations/spend_limits/effective`, a beta Claude API endpoint for Claude Enterprise organizations only, counts members when it paginates and never splits one member's periods across pages. A member can contribute several rows, one per period. The page size comes from the `limit` query parameter, which is a maximum number of members: 20 by default, at least 1 and at most 1000.